Transparency obligations are what attach to the limited-risk tier of the EU AI Act, as one inventory skill describes it. That tier holds deepfakes, chatbots that interact with natural persons, and those biometric categorization and emotion recognition systems that Article 5's prohibitions do not reach. Minimal risk is the remainder, for systems that are not prohibited, high-risk, general-purpose AI or limited-risk. This placement is made by `/ai-inventory`, a skill in the ai-governance-legal plugin.